# Review checklist for a canvas-design philosophy

In the canvas-design skill from Anthropic's anthropics/skills repository, Claude is instructed to write a design philosophy, an aesthetic movement in prose, which is afterwards expressed as visual art. A draft can be checked against the skill's instructions on visual content and on text. Three of the skill's example philosophies serve as reference points below.

**Check 1: Does the draft cover the five aspects?** The philosophy should express how it manifests through space and form, color and material, scale and rhythm, composition and balance, and visual hierarchy.

**Check 2: Is its visual language concrete?** The examples name specific means.
- "Analog Meditation" seeks quiet contemplation through texture and breathing room. It names paper grain, ink bleeds, vast negative space and a Japanese photobook aesthetic.
- "Organic Systems" rests on natural clustering and modular growth patterns, shown in rounded forms and organic arrangements.
- "Geometric Silence" stands for pure order and restraint, with grid-based precision, and is summed up as Swiss formalism meeting Brutalist material honesty.

**Check 3: Does it push ideas into the design?** The philosophy must emphasize four things: visual expression, spatial communication, artistic interpretation and minimal words. The governing line is "Information lives in design, not paragraphs."

**Check 4: Would it lead to the right proportion of text?** The resulting artifacts should be 90% visual design and 10% essential text. Each of the three examples has its own way of holding text down. "Analog Meditation" allows short phrases and never explanatory blocks, "Organic Systems" uses text only for key labels floating in space, and "Geometric Silence" sets small essential text among large quiet zones.